After a bucket is connected as a storage destination for Enterprise Frontier Safeguards on Claude Platform on AWS (a beta feature), each maintenance task maps to an `aws-external-anthropic` IAM action, granted on `Resource: "*"` in a policy of your own. Renaming what the destination displays needs `UpdateAccountExternalStorage`. Seeing all destinations needs `ListAccountExternalStorages`, and inspecting a single one needs `GetAccountExternalStorage`. Removing a destination, which does not delete your S3 bucket, needs `DeregisterAccountExternalStorage`.